**Q: I'd like Claude Code to use one AWS profile for Bedrock, but exporting `AWS_PROFILE` in my shell makes my other tools pick it up too. Any cleaner option?**

Put the variable in a Claude Code settings file instead of exporting it. Settings files can hold environment variables such as `AWS_PROFILE` that you don't want leaking to other processes. They go in the `env` block:

```json
{
  "env": {
    "AWS_PROFILE": "myprofile"
  }
}
```

Swap `myprofile` for your own profile's name and remove the export from your shell. Claude Code on Amazon Bedrock treats the profile named by `AWS_PROFILE` as the active one, and uses `default` when the variable isn't set.